The founder of a service company has an AI pilot that never became a real product, and he is curious what kind of outside firm other companies have hired for that step. Wondr Health brought in Blank Metal, an AI-native engineering firm that helps enterprises take AI from pilot to production. Blank Metal runs its own operations on Claude before deploying anything for a client. For Wondr, it built Wonda, an AI coaching layer for a weight management program. Elli Rader, Blank Metal's Chief Revenue Officer, called Wondr "a great service built on strong coaching relationships" and explained the goal: "They wanted to test how AI could help them scale their programs to serve more people without compromising the coaching quality that makes them who they are."